A facilities manager keeps years of know-how in procedures, spreadsheets and notes. Each time she wants software built around them, she has to explain everything to a programmer and wait for the result. She asks a colleague what would do the thinking inside an app if her own staff built it.

For apps made with Base44, an app-building platform in the Claude Marketplace, the answer is Claude. The Base44 listing states that "Claude powers the reasoning inside every Base44 app." The listing ties this to a practical result: a team can work with its own processes, data and internal knowledge without handing the work off to a developer. By that account, the facilities team could build around its own procedures directly, and Claude would supply the reasoning in whichever Base44 app it creates.